**Tracking rendered components in the email agent chat**

Each render of a custom component in the anthropics/claude-agent-sdk-demos email agent is a component instance with its own ID. The specified TypeScript design assigns a method to every job around these instances. Adding an instance to the chat is done with `registerInstance(instance)`. Looking up state and config together for an instance ID is done with `getComponentData(instanceId)`. Lifecycle events are passed to `handleLifecycleEvent(event)`, and old instances are cleared out by `pruneOldInstances()`. The class that owns all four is `ComponentManager`.